# Chat and Live Captions in the Zoom Video SDK for Web

Text reaches a Zoom Video SDK for Web application from chat and from live transcription. The event-handling guide in the partner-built Zoom plugin (GitHub repository `anthropics/knowledge-work-plugins`) covers both with listeners registered through `client.on('event-name', handler)`. The argument passed to a handler is called the payload.

## Chat

When a chat message is received, `chat-on-message` fires. Its payload has five fields: `sender`, `receiver`, `message`, `timestamp` and `id`. The sender's name is read as `sender.name`.

```javascript
client.on('chat-on-message', (payload) => {
  const { sender, receiver, message, timestamp, id } = payload;
  console.log(`[${sender.name}]: ${message}`);
  addChatMessage(payload);
});
```

A second event, `chat-privilege-change`, fires when the host changes the chat privilege. The new setting arrives as `chatPrivilege`, with values such as `ChatPrivilege.All`, `ChatPrivilege.NoOne` and `ChatPrivilege.EveryonePublicly`. The guide's handler passes it to `updateChatUI(chatPrivilege)`.

## Live transcription

Transcribed text comes through `caption-message`, whose payload holds `text`, `displayName`, `done` and `userId`. The `done` flag separates drafts from finished text. A value of `false` marks a partial, or interim, result, and `true` marks the final result.

Two further events describe the state of transcription rather than its words. The payload of `caption-status` contains `autoCaption` and `language`. The handler for `caption-enable` has a different shape, because it receives a single value, named `isEnabled` in the guide, that says whether captions are enabled or disabled.

```javascript
client.on('caption-status', (payload) => {
  const { autoCaption, language } = payload;
  console.log('Caption enabled:', autoCaption, 'Language:', language);
});

client.on('caption-enable', (isEnabled) => {
  console.log('Captions:', isEnabled ? 'enabled' : 'disabled');
});
```